Before you change `agent_identity.token_lifetime` on a self-hosted Claude Managed Agents server, look up `limits.mcp_call_timeout`. The lifetime must be at least that timeout plus `1m`, and it can't exceed `15m`. Its default is `5m`. The value is the time from an agent token's `iat` claim to its `exp` claim. Shortening it doesn't affect tokens already sent, because each of those stays valid until its own `exp`.